Why would a Managed Agents (beta) session ignore the effort level saved on its agent? One cause is a per-session `model` override written for some other purpose, such as setting `inference_geo`. The agent's level is not inherited by the override, so the session falls to the model's default effort level. Keeping the intended level means stating `effort` again inside the override's `model` object.

```typescript
agent: {
  type: "agent_with_overrides",
  id: "agent_abc123",
  model: { id: "claude-opus-5-6", inference_geo: "us", effort: "high" },
}
```